**The Python SDK's `client.messages.parse()` takes `output_format`. I'm now building the Claude Messages API request body myself. Where does the schema go?**

In the body you send to `https://api.anthropic.com/v1/messages`, JSON outputs use `output_config.format`, with `type` set to `"json_schema"` and the schema under `schema`:

```json
"output_config": {
  "format": {
    "type": "json_schema",
    "schema": {
      "type": "object",
      "properties": {
        "name": {"type": "string"},
        "email": {"type": "string"}
      },
      "required": ["name", "email"],
      "additionalProperties": false
    }
  }
}
```

Place it next to `model`, `max_tokens` and `messages`. The Python SDK was sending your `output_format` schema as this same field: SDK helpers set `output_config.format` for you and parse the response into your type. Without a helper, you read the JSON from the response's text content block yourself.